The Spend Limits API and the Claude Tag API cover two jobs that Claude Enterprise project tags do not. The Spend Limits API sets a spend limit on each member of an organization. The Claude Tag API changes Claude's settings in Slack. Project tags, a beta feature, are labels on claude.ai projects that classify usage and cost, and they have no relation to those Slack settings despite the similar name.